In earlier Claude Code versions, a `claude -p` command launched inside a session took on the ID and the transcript of that surrounding session. Operators of self-hosted runners who want that behavior back got a switch for it in Claude Code 2.1.317 (November 3, 2026). The switch is `CLAUDE_CODE_DISABLE_NESTED_SESSION_ID`, given the value `1` on the runner.